An agency builds chat assistants for clients and gives each client a separate Claude workspace. A developer wants one client's caps for `claude-opus-5-6` and tries reusing the model filter that worked for the whole company. In the Rate Limits API, the `model` query parameter is supported only on the organization endpoint, `/v1/organizations/rate_limits`. The workspace endpoint, `/v1/organizations/workspaces/{workspace_id}/rate_limits`, doesn't accept it. The fix is to list the workspace's entries and filter on `models` locally, shown here in the Python SDK with an Admin API key:

```python
client = anthropic.Anthropic()

for entry in client.organization.workspaces.rate_limits.list(
    "wrkspc_01JwQvzr7rXLA5AGx3HKfFUJ"
):
    if entry.models and "claude-opus-5-6" in entry.models:
        for limit in entry.limits:
            print(f"{limit.type}: {limit.value}")
```

By default this list holds only overrides, meaning values stored on the workspace. If nothing prints, the workspace inherits the organization's limits for that model's group.